For an internal dashboard, a film festival's developer wants a badge on each program-notes job that says whether a cut-off draft can be continued. Her first idea was to flag any text that lacks a final period.

The response fields say it directly when the request uses Resumable Messages, the Claude API beta (header `resumption-2026-10-08`) that spreads one assistant turn over several requests. A response paused at its output limit looks like this:

- `stop_reason` is `max_tokens`.
- `content` holds the blocks that are complete, such as a finished thinking block.
- `incomplete_content` holds the unfinished part, for example an `incomplete_text` item.
- `stop_details.resumption` has the type `available` and carries the resumption token, which the next request sends to continue.

The badge should key on `stop_details.resumption`, since `max_tokens` alone does not prove that a token exists. A short response might not get one.